The `anthropic-user-profile-id` header has to match the flagged message being read through the Safety Cases API (beta) on Claude Platform. This rule is for keys that can read messages sent with a user profile, which are some Enterprise Admin API keys in some organizations. If the message has a user profile, put that profile's ID in the header; omitting it or naming a different profile returns a 404 error. If the message has no user profile, omit the header, since sending an ID also returns 404.